A developer runs a language-tutoring platform on Claude, and a school network that uses it holds its own Amazon S3 bucket. The network's administrator sees a role for transcripts in the setup file and asks whether it can open what it stores.

It cannot. In the CloudFormation template for an Enterprise Frontier Safeguards (EFS) customer-held S3 bucket, the transcripts role is the IAM role named `anthropic-efs-${RoleDigest}-transcripts`. Anthropic uses it for three jobs under the `transcripts/` prefix: writing transcripts, listing them, and permanently deleting them.

The developer can point to the role's policy. Its S3 actions are `s3:PutObject`, `s3:ListBucketVersions`, `s3:DeleteObjectVersion` and, for setup probes under `transcripts/test-setup/`, `s3:DeleteObject`. No statement grants `s3:GetObject`. The role's own description ends with the same limit: "it cannot read one." A transcript can enter and leave the bucket through this role, but the role never reads it back.